A retail company's administrator set the built-in browser in Claude Desktop to block websites by default and allowed a supplier portal. After an update, buyers report that Claude can't open the portal, although it is still allowed. The company runs a third-party (3P) deployment.

An old blocked list is the likely cause. In Claude Desktop v19.9903.0 (2026-12-10), the 3P setting `builtinBrowserBlockedDomains` began applying also when `builtinBrowserDefaultDomainPolicy` is `block`. A site on the blocked list is therefore refused under that default policy, even if the organization allows it.

The release gave the remedy: if Claude can't open a site that you allow, remove it from the blocked list. The administrator looks through `builtinBrowserBlockedDomains`, finds the supplier's domain left there from an earlier setup, and deletes that entry.